**Could a timestamp in my system prompt cause a 400?**

*Odd one! My Claude Sonnet 5.6 bot rebuilds its system prompt each turn with the current time. Turn one works, then later turns fail with a complaint about a thinking block. I never touch those blocks.*

Yes, the changing system prompt can cause it. When you send earlier thinking blocks back to the Claude API (preserved thinking), a history-editing check verifies that the conversation still matches the one that produced each block. If the system prompt, the tool list or an earlier message differs, the request can be rejected with a 400. On Claude Sonnet 5.6, the check covers every account.

The lasting fix belongs in your harness, the code that assembles requests: it has to stop editing history, which includes rewriting the system prompt.